Marta runs a small tutoring business and inherited an app that a contractor built to run inside Zoom calls. Before she hires someone to extend it, she wants to know whether the guidance her new developer plans to follow matches the library version in the project.

The zoom-apps-sdk skill, part of the partner-built Zoom plugin in the anthropics/knowledge-work-plugins repository, states the version it was written against. It is based on `@zoom/appssdk` v0.16.x, and it lists 0.16.26+ as the latest. `@zoom/appssdk` is the npm package of the Zoom Apps SDK, the JavaScript library for web apps running in Zoom's embedded browser.

Marta can compare the package version in her project with that 0.16.x line. For version compatibility questions, the skill points to its migration guide, `troubleshooting/migration.md`.